Decision Tree Navigation, part of the scientific-problem-selection skill in Anthropic's bio-research plugin, defines four altitude levels from which a researcher can view a project. Level 1, Ground Level, is doing the work, troubleshooting and optimizing. Level 2, Strategic Altitude, asks "What did we learn? What should we do next?" Level 3, Field Altitude, asks how the work fits in the broader landscape. Level 4, Career Altitude, asks "Is this the right use of my finite time?"